**Listing a server that is reached over a URL**

To publish a Model Context Protocol (MCP) server that is reached at a web address, the publisher gives the MCP Registry a transport type and a URL, and the server must be publicly accessible at that URL. Both values go into an entry with `type` and `url` fields, and such entries form the `remotes` array of `server.json`. The Registry is still in preview.

```json
"remotes": [{"type": "streamable-http", "url": "https://analytics.example.com/mcp"}]
```